**Q: Never set effort on Claude Haiku 5.5. What am I getting? I figured `high`.**

You're getting `medium`. That is the default effort level for Claude Haiku 5.5, so Messages API requests that leave effort unset run at it. Effort is one of the settings on the Claude Platform that trade cost against intelligence, and `high` is a change away from the default on this model. Be careful about switching in a cached conversation: in Anthropic's test on Claude Haiku 5.5 with about 101,000 cached tokens, a top-level change to `high` read only the 20,000-token system prompt and rewrote 81,000 tokens, whereas a per-message effort change read everything from the cache.